**Standard JWT claims in a Claude sign-in ID token**

The ID token from signing in with Claude, a Beta Service, is a signed JWT, and an app validates it before using any claim.

| Claim | Meaning |
| --- | --- |
| `iss` | `https://identity.anthropic.com/users` |
| `aud` | The app's client ID |
| `iat` | Issue time |
| `exp` | Expiry time, 10 minutes after issue |
| `nbf` | Time before which the token isn't valid |
| `jti` | Unique ID of the token |

A refresh produces an ID token with fewer claims than a sign-in does.